**Using `MCPClient` as an async context manager**

`MCPClient` is the custom Python class that wraps the MCP Python SDK session in the Claude Academy course on Claude with Google Cloud's Vertex AI. It is opened with `async with` and takes the Model Context Protocol (MCP) server's `command` and `args`. Inside the block, the client's methods are available, so a quick test lists the server's tools and prints them:

```python
async with MCPClient(
    command="uv", args=["run", "mcp_server.py"]
) as client:
    result = await client.list_tools()
    print(result)
```